# Code review: an `admin` block for a Claude apps gateway

A teammate proposed this addition to `gateway.yaml`, the configuration file of the Claude apps gateway:

```yaml
admin:
  write_keys:
    - { id: shared, key: "${GATEWAY_ADMIN_WRITE_KEY}" }
  blocked_message: see link
  identity_retention_days: 400
  pooled_priority_order: [eng-platform, eng-all]
  billing_group_tag: team
```

**`write_keys`:** Terraform and CI would both send this key, so the audit log would show `admin-key:shared` for both. A key's `id` is logged as `admin-key:<id>` to make it attributable, so give each caller its own. The field is an array, which also allows rotation: add the new key, roll clients, remove the old.

**`blocked_message`:** The gateway appends this text verbatim to the `429 billing_error` that a blocked developer sees, so the whole instruction, URL included, belongs here. Leaving the field unset would send the default message alone.

**`identity_retention_days`:** This is the last-seen TTL for `principal_emails` rows, which store each developer's email, display name, and groups (PII). The default of `90` is intentionally shorter than spend retention, 13 months by default, so that a deprovisioned identity ages out while its spend counters stay. A value of 400 gives that up.

**`pooled_priority_order`:** This names the groups whose pooled budgets, monthly limits shared by a group, are tried first. Without `pooled_conflict_rule: priority_list`, the gateway ignores it and logs a boot warning. It needs v2.1.319 or later and holds at most 50 names, each listed once and spelled as the identity provider sends it.

**`billing_group_tag`:** The short label `team` enables logging spend by group. Confirm that the gateway runs v2.1.327 or later.

```yaml
admin:
  write_keys:
    - { id: terraform, key: "${GATEWAY_ADMIN_WRITE_KEY_TF}" }
    - { id: ci,        key: "${GATEWAY_ADMIN_WRITE_KEY_CI}" }
  blocked_message: request an increase at https://go.example.com/claude-limits
  pooled_conflict_rule: priority_list
  pooled_priority_order: [eng-platform, eng-all]
  billing_group_tag: team
```